**Nested levels of `act`: `act.act` through `act.act.act.act`**

`act.act` is the first nested level of the `act` delegation chain in a Claude Code self-hosted environment session token (`CLAUDE_CODE_SESSION_ACCESS_TOKEN`; public beta, Team and Enterprise plans). The levels below the session's creator are:

| Path | Actor | Subject |
| :- | :- | :- |
| `act.act` | The runner that spawned the session | `act.act.sub` is `ccr:runner:<runner_id>` |
| `act.act.act` | The environment | `act.act.act.sub` is `ccr:pool:<pool_id>` |
| `act.act.act.act` | The identity that created the environment secret the runner registered with | |

Nothing is nested beyond `act.act.act.act`.